Hana runs operations at a bicycle repair chain. Her inventory vendor announced a new server address, and she wants Claude talking to that address rather than the old one she set up last year.

Her inventory tool is a connector from the Claude Connectors Directory, and an existing connector keeps using the endpoint URL it was installed with. Moving to the provider's new endpoint takes three actions:

1. Remove the existing connector, which by now is labeled as custom.
2. Add the connector again from the directory, which she can browse for her own account at claude.ai/customize/connectors.
3. Authenticate with the service again when Claude prompts her.

The removal matters: if Hana adds the directory listing while the original is still in place, she has two connections, one on each endpoint.